**Whose organization is the request in? A before-and-after comparison**

When an app calls the Claude API with a customer's own key, and later switches that customer to Linked billing, the customer keeps paying for the requests billed to them. The place where those requests run changes: they now run in the app's organization. Linked billing is part of Claude Platform OAuth, a Beta Service whose behavior can change and that might not suit production use.

| Item | After the move to Linked billing |
| --- | --- |
| Rate limits | Your organization's apply |
| Data terms | Your organization's apply |
| Customer's zero data retention | Doesn't apply |
| Customer's business associate agreement (BAA) | Doesn't apply |
| Customer's customer-managed encryption keys (CMEK) | Don't apply |
| Customer's IP allowlist | Doesn't apply |
| Message Batches | You pay |
| Claude Managed Agents | You pay |
| Billable code execution | You pay |

The table holds the two costs to weigh before a migration. The first six rows follow from the requests living in your organization. Any of those four customer-side arrangements stops covering the traffic, even though the bill goes to that customer. The last three rows are features that can't bill a customer.

A new duty arrives with the move, because billing now depends on a link that the customer can end without Anthropic telling you. A product that wants to know ahead of a refusal has two options. It can check the link when the customer begins an action that bills them, or it can check all customers on a schedule and keep its list of linked customers current. Frequent checks surface an unlink earlier, and each extra check is another request.